**Decision Guide: Choosing a COBOL Modernization Path and an Order of Work**

Anthropic's article on COBOL modernization with AI offers material for two decisions: which approach to take, and which parts of the codebase to handle first.

**Decision 1: Which approach suits the system?**

- If speed and cheaper infrastructure are the goal, *rehosting* moves the COBOL without changing it. The code stays as hard to maintain as before.
- If the structure needs improving while behavior stays the same, *refactoring* does that.
- If a commercial product fits the need, *replacing* swaps the system for it.
- If the aim is the largest payoff, *rewriting* converts the code to a modern language like Java or Python. Anthropic says this path has historically carried the highest cost and risk, and that AI changes its economics more than those of the other three.

**Decision 2: What does the codebase map say about each component?**

Anthropic describes a phase called risk analysis and opportunity mapping, which follows AI's mapping of the codebase. In it, AI can assess which components are safe to move and which need careful handling. Four findings guide the order of work:

- A module that is highly coupled to others can be riskier to modernize.
- A component that is isolated is a candidate for early, independent modernization.
- Logic that appears in duplicate points to a refactoring opportunity.
- An area with accumulated technical debt gets documented so that it does not become a migration surprise.